**Comparison: billing setup, invoices and revenue in the Sequence connector for Claude**

The Sequence connector, available in the Claude marketplace, gives Claude tools for a user's Sequence billing and revenue data. It has five key features: looking up customers, tracking invoices, inspecting billing setup, reviewing credit notes and reporting on revenue. Three of the five deal with money that customers are billed, and they serve different purposes.

| Feature | What it does | Tools include |
|---|---|---|
| Inspect billing setup | Explores billing schedules, products and price lists to show how customers are billed | `getBillingSchedule`, `listBillingSchedules`, `getProduct`, `listProducts`, `listPrices` |
| Track invoices | Reviews invoices to find outstanding and overdue revenue | `getInvoice`, `listInvoices`, `getOutstandingInvoices` |
| Report on revenue | Pulls invoiced revenue to support reporting and analysis | `getInvoicedRevenue`, `getRevenueJournal`, `listRevenueJournals`, `getRevenueWaterfall` |

Billing setup concerns the arrangement behind the charges. A question about how a customer is billed points to schedules, products and prices.

Invoice tracking and revenue reporting both mention revenue, but they look at it for different reasons. Tracking invoices is about locating revenue that is still outstanding or has become overdue. Reporting on revenue takes invoiced revenue as material for reports and analysis, with tools named for revenue journals and a revenue waterfall alongside `getInvoicedRevenue`.

The two features left out of the table, customer lookup and credit note review, cover the customers themselves and the credit notes and adjustments related to invoices.